**Remote Control threads in Claude Code Projects**

A Remote Control thread is a Claude Code project thread that runs on your own computer instead of as a cloud session. When Claude starts a thread through Remote Control, it is a Claude Code session in a folder on your machine. Ask for one when a task needs something that exists only there, such as a local database, a device emulator, or an API behind your VPN. Projects are in public beta, and Team and Enterprise organizations need an Owner to turn Remote Control on.